# Decision guide: changing a Claude Code session from your phone or browser

With Remote Control, claude.ai/code or the Claude app controls a Claude Code session on your machine. Several actions taken on the device have effects on that machine, and their reach differs.

**You want another model for this session only.** Use the device's model control. Claude Code runs the session on the model you pick, and the choice applies to the current session alone. Picking a model from a connected device requires Claude Code v2.1.238 or later.

**You want another model from now on.** Send `/model <name>` from the device to an interactive session. Besides switching the session, Claude Code sets that model as your default for new sessions, so avoid this form for a brief experiment.

**You want a different effort level.** Either `/effort` or the device's effort control applies the level to the session on your machine. The effort control needs Claude Code v2.1.234 or later there. One exception overrides both methods: a level pinned with `CLAUDE_CODE_EFFORT_LEVEL` stays in place.

**You want a clearer title.** Rename the session from claude.ai or the Claude app, and the local title listed by `claude --resume` changes as well. A session with no explicit name may not need renaming, because Claude Code updates its title to reflect your prompt after you send one.

**You want to halt background work.** On connecting, the device lists the subagents and workflows already running in the background. Stopping one from the device is a real stop: Claude Code ends that task on your machine.